**What's the difference between noop and stop on a wake-up?**

*I'm new to the TypeScript Agent SDK and was reading the inputs Claude sends during a `/loop`. I see `noop` and `stop` on the `ScheduleWakeup` tool, and they both sound like "do nothing". Which one actually ends the loop?*

`stop` does. `ScheduleWakeup` schedules one-shot wake-ups and backs Claude Code's self-paced `/loop` command, and its two Boolean fields have separate jobs:

```typescript
noop?: boolean;
stop?: boolean;
```

With `stop: true`, the pending wake-up is cancelled and any self-paced `/loop` ends. That field requires Claude Code v2.1.202 or later. Because the SDK's patch number tracks the Claude Code version it bundles, that corresponds to SDK v0.3.202 or later.

With `noop: true`, the call reports a wake-up where nothing changed.